After an audit of his print server, Viktor asks which items he should fix, which he should only review, and whether patches come included.

The attack-surface-analysis skill's early reachability audit, in the Claude Security plugin for Claude Code, sorts items two ways. Intended-early items, whose function requires running before a boundary such as authentication, head the audit-attention list. They cannot be moved, so they earn scrutiny in proportion to their exposure.

Unintended-early items, every state-ordering gap, and boundary bookkeeping defects are findings. For each finding, the skill tells Claude to name the smallest change that would fix it: add the state guard, check state before parsing, gate the dispatch, or record the crossing.

Viktor gets no patches from this audit. Naming the direction is in scope, but designing and applying the change is not.